**I hate compiling changelogs by hand. Can I offload that to Claude Code and walk away?**

Yes. Changelog updates suit a Claude Code cloud session, which runs on cloud infrastructure against your GitHub repository. Claude goes through the commit history independently, pulls out the meaningful changes, and sticks to the changelog format you already use. The job is tedious for a person yet straightforward enough that Claude can finish without asking which commits to include or how to categorize them. A prompt along these lines works:

```
Update CHANGELOG.md with all changes since the v2.3.0 release:
  - Review commits on main branch since that tag.
  - Categorize changes into "Added", "Changed", "Fixed", and "Removed" sections.
  - Include the commit hash for each entry.
```

Review the result once it is complete.